Comparing two Claude model and effort pairings as a ratio gives a sturdier result than quoting each one's absolute cost, provided both were costed by the same accounting. A harness ledger and API billing can report materially different totals for one run, so a reader of a cost walk's results has to be able to see which accounting each number came from. Each cell therefore carries a label for it, and that label is the cell's billing basis.